**Moving tool connections from Claude Desktop into the terminal**

Lucía Ismail set up four tool connections in Claude Desktop on her Mac over several months. Now she has started coding with Claude Code in the terminal, and she is about to retype each one by hand.

She can skip that. Those connections are MCP servers (MCP, the Model Context Protocol, is the open standard that links AI tools to outside systems), and Claude Code has an import command for them:

```bash
claude mcp add-from-claude-desktop
```

An interactive dialog opens, and Lucía ticks the servers she wants to bring over. The command finds them by reading Claude Desktop's configuration file in its standard location.

Platform support is limited to macOS and Windows Subsystem for Linux (WSL). A teammate on another system can't use this import.